**My transcript shows "Not executed: an earlier computer action in this turn failed." Is that a bug in my driver?**

That line comes from the SDK's tool runner. With the computer toolset in the Claude Python and TypeScript SDKs (beta), once a computer call fails, the runner skips the later computer calls in the same turn and answers each one with this text:

```
Not executed: an earlier computer action in this turn failed.
```

To find the cause, look at the earlier call in that turn that failed. Skipped browser calls get a different text, so this message is specific to computer calls. If you replace the tool runner with a loop of your own, your loop should answer the skipped computer calls with exactly that string.